The review-contract skill in Anthropic's Legal Productivity Plugin has a defined path for when no playbook (the organization's set of contract positions) is configured. Claude informs the user that none was found and offers two options. One is help setting up a playbook by walking through positions for key clauses. The other is a generic review that takes widely accepted commercial standards as its baseline. If the generic route is taken, Claude must clearly note that the review rests on general commercial standards, not the organization's specific positions.